**Would removing a skill save the amount shown next to it?**

A request that activates a skill would have had a cost even with the skill inactive, so the amount reported beside a skill is not the extra expense that the skill adds. It describes the requests or messages in which the skill was involved. This holds for both amounts that Get Skill Usage returns, `attributed_list_price` (list-price value) and `estimated_overage_spend` (estimated overage). Claude Enterprise organizations retrieve them through the Claude API at `GET /v1/organizations/analytics/skills`, using a key that has the `read:analytics` scope.